**Malformed or merely missing**

Should a failed lookup open a bug ticket or mark a record as stale? A developer building alerting for a freight rail company's Slack automation currently treats both failures alike.

The Claude Tag API (beta, Claude Enterprise organizations only) separates them by status code. An `id` that isn't a valid identifier of its kind returns `400`, which points to bad input. A valid one returns `404` in cases that include these:

- A channel ID (`slch_`) or workspace ID (`slws_`) names none of the organization's channels or workspaces.
- The Claude Tag Bundle in the path doesn't hold the given credential (`apc_`) or domain entry (`apr_`).

For the second case, he should check the pairing of `{bundle_id}` and the inner ID. If every request returns `404`, he should first check for a missing `anthropic-beta: experimental-claude-tag-2026-10-21` header.